Where do end customers' user profiles come from when requests run on the Google managed offering of Claude Models on Google Cloud? They come from an Anthropic organization on a different platform, and two kinds qualify. You may choose an organization on Claude Platform on AWS. If you don't make that choice, the profiles whose IDs you attach to Claude Models on Google Cloud (Google managed) requests are created in an organization on the Claude API.